Before promising a date to his manager, Tomasz, a platform engineer at a logistics company, wants to know what he needs so that dispatchers can reach the company's LLM gateway from Claude Desktop with their work logins.

He is planning gateway single sign-on for Claude Desktop, which has three prerequisites:

- An LLM gateway that can validate JSON Web Tokens and that meets the Claude Desktop gateway requirements. LiteLLM, Kong, Envoy, and Azure API Management all support this validation.
- Admin access to the identity provider, so that a new application can be registered. The provider can be Microsoft Entra ID, Okta, or another OpenID Connect provider that doesn't require a client secret.
- A way to push managed configuration to user devices, which is the company's existing MDM.

Tomasz already runs Kong and an MDM, so the open item is getting admin access to the identity provider.